Every client of a logistics customs-form helper is working except the freight forwarder added this morning, whose calls to Claude come back with `storage_not_approved`. Going by the word "storage", the developer starts checking bucket permissions.

The error points somewhere else. On Claude Models on Google Cloud (Google managed) with Enterprise Frontier Safeguards (EFS), a beta that Google Cloud calls Preview, each end customer has a user profile whose ID accompanies every request. For `storage_not_approved`, the check is whether the request names an active profile. In Python:

```python
client = anthropic.Anthropic()
profile = client.user_profiles.retrieve(profile_id)
print(profile.programs)
```

`programs.efs.status` should be `active`, and the request should carry that `uprof_` ID in the `anthropic-user-profile-id` header. If the profile was only just created, timing may explain the error, because a new profile can take a minute or more to reach Google Cloud.